After a machine goes down overnight, a plant manager wants the morning report to hand him the best possible schedule for the whole shop. The `daily-production-report` skill in Anthropic's Claude for Manufacturing plugin is written not to produce one.

Its reference file, `reschedule-scope.md`, states: "This is not finite-capacity scheduling." The file reasons that producing an optimal shop schedule is a constraint-optimisation problem, and that a language model asked to do it will return a plausible-looking schedule that quietly violates constraints. It calls that result "worse than returning nothing", because a scheduler who accepts it discovers the violation on the floor. At that point the report has caused a problem it was supposed to report.

The manager can instead get a reschedule proposal: one or two specific moves, presented as checked, with the checks listed.